**What do I give up if I turn off Check prompts and tool calls in Inference hooks? I only care about file labels.**

You give up all inspection of conversation traffic. With **Check prompts and tool calls** off, your AI security server no longer receives the text extracted from allowed files that prompt frames can hold. It also stops receiving members' prompts, tool calls, and text that an app puts in a message, so none of those get checked.

File checks (beta) have their own switch, **Check files**, and can keep running. Have the server answer prompts anyway, because **Test connection** sends only a test prompt. Inference hooks are for Claude Enterprise organizations, and those on a HIPAA-ready Enterprise plan, plus a few other organization types, can't turn this switch off or use the file settings.